An engineer building a home-inspection report generator has been chopping long inspection files into small pieces and running photos through a separate captioning step before asking a model for a summary. He is checking whether Claude Sonnet 5.5 needs that much preparation.

Claude Sonnet 5.5 has a context window of 1M tokens, so a file that fits within that size needs no splitting. The model accepts both text and images as input, which lets him send the photos themselves, and it produces text as output. On the synchronous Messages API, a response can reach at most 128K tokens.

Dates matter as well. The reliable knowledge cutoff of Claude Sonnet 5.5, the date through which its knowledge is most extensive and reliable, is June 2026, and its training data cutoff is also June 2026. Newer reference material belongs in the prompt.